The Extend plugin for Claude, which parses, extracts, classifies and splits documents according to its marketplace listing, includes tools for cancelling runs and tools for deleting runs and files. The cancel tools are `cancel_classify_run`, `cancel_extract_run`, `cancel_split_run` and `cancel_workflow_run`. For deleting runs, it has `delete_classify_run`, `delete_edit_run`, `delete_extract_run`, `delete_parse_run`, `delete_split_run` and `delete_workflow_run`. A further tool, `delete_file`, is named for deleting a file.